Oksana's background build script for Claude Code prints progress lines and then a status report meant for Claude. Her teammates run different Claude Code versions, and she wants an output format that works for everyone.

The script is an async hook, a Claude Code command hook with `"async": true` whose JSON response reaches Claude after it exits. The response should be printed alone on stdout. If the hook also prints other text, as hers does, the response goes on one line of its own:

```bash
echo "Building..."
jq -nc --arg msg "Build finished" '{hookSpecificOutput: {hookEventName: "PostToolUse", additionalContext: $msg}}'
```

A response that spans several lines, such as indented JSON, requires Claude Code v2.1.295 or later. With a mix of versions on the team, Oksana keeps the JSON on a single line.